Claude Haiku 5.5, Claude Sonnet 5.6, Claude Opus 5.6, and Claude Fable 5.2 form a price ladder, listed here from the lowest base price upward.

| Model | Input / output per million tokens | Comparative latency |
| :-- | :-- | :-- |
| Claude Haiku 5.5 | From $0.10 / $0.50 | Fastest |
| Claude Sonnet 5.6 | $2 / $10 | Fast |
| Claude Opus 5.6 | $4 / $20 | Moderate |
| Claude Fable 5.2 | $8 / $40 | Moderate |

Haiku's figures are starting prices. The latency labels compare models within the current lineup, while real latency depends on prompt length, output length, and thinking effort.